The Proposed Agenda is a part of the client review prep document that the `/pre-meeting` skill in Anthropic's Claude for Financial Advisors plugin assembles. The skill has Claude write it directly from the data gathered for the meeting. An agenda or prep generated by Zocks, the skill's example meeting-intelligence tool, is never to be called a substitute for it, and the same holds for Zocks's Default Prompts.